**Q: Inherited an Anthropic federation rule called `azure-inference-worker`. What do the `fdis_`, `svac_` and `wrkspc_` IDs and the 600 mean?**

Leaving aside `name` and `match`, a Workload Identity Federation rule of that kind for an Azure managed identity looks like this:

```json
"issuer_id": "fdis_...",
"target": {
  "type": "service_account",
  "service_account_id": "svac_..."
},
"workspace_id": "wrkspc_...",
"oauth_scope": "workspace:developer",
"token_lifetime_seconds": 600
```

The `fdis_` ID points to the federation issuer registered for your Microsoft Entra tenant. The `svac_` ID names the service account the rule targets, and `wrkspc_` identifies the workspace, with the OAuth scope `workspace:developer`. The 600 seconds is the lifetime of the Anthropic access token that the exchange returns, which the SDK refreshes for you. It has no bearing on the Entra token's lifetime.